Before installing anything for his agency, Kwame wants to know what he is actually getting. His clients advertise in different places: a law firm on LinkedIn, a furniture maker on Pinterest, a game studio on Reddit and TikTok. One tool that claims to cover everything makes him ask how it is divided up.

The "What's included" list for Social Ads by OG, a plugin in the Claude marketplace, shows six components, one for each ad platform:

- `linkedin-ads`
- `meta-ads`
- `pinterest-ads`
- `reddit-ads`
- `snapchat-ads`
- `tiktok-ads`

Each entry is described as working "with Opus Growth", as in "Reddit Ads with Opus Growth". For Kwame, the law firm maps to `linkedin-ads`, the furniture maker to `pinterest-ads`, and the game studio to `reddit-ads` and `tiktok-ads`. The `meta-ads` component handles Facebook and Instagram together.